**Q: Won't anything I learn about working with AI be obsolete as soon as the next model comes out? Why study a framework?**

The AI Fluency Framework, which is taught in the Claude Academy course "AI Fluency: Framework and foundations," is meant to hold up through that kind of change. It consists of four interconnected competencies: Delegation, Description, Discernment, and Diligence. Together they enable human-AI collaboration that is more effective, efficient, ethical, and safe, regardless of which new AI models or tools emerge. The competencies connect to each other in practice. For example, the course teaches you to refine results through the Description-Discernment loop, which links two of the four.